**Q: We don't use Shopify, and our stock count is literally done on a clipboard. I assume the inventory-planner skill is useless to us without a connected store, right?**

A: No, it works without one. The inventory-planner skill in Anthropic's Small Business plugin prefers Shopify for sales and inventory levels, and Square and NetSuite work the same way, but a connector isn't required. The fallback is a CSV of sales history plus a stock-on-hand count, supplied either as two files or as one file holding both. That path is fully supported, needs zero connectors, and gives the same output as the connected options. The skill also notes that many businesses count on a clipboard and treats such a count as a legitimate input.